When Claude asks for a mouse click at some position on a desktop, the application needs to know what the numbers are measured against. They are pixel positions within the screenshots that the application itself supplied, not positions in a screen size declared ahead of time. No such size is declared in the tool entry: the Claude API computer use toolset, written as `{ "type": "computer_toolset_20260801" }`, takes no display dimensions.